**Drugs and Devices in the Arca Life Sciences Plugin: A Comparison**

The Arca Life Sciences plugin for Claude (marketplace title: Arca FDA, Trials & PubMed) covers both drugs and medical devices. The two product types draw on different records, and they meet again under safety.

| Topic | Drugs | Medical devices |
|---|---|---|
| Product and labeling records | Drug labels, package inserts, prescribing information, boxed warnings, DailyMed | AI-enabled devices |
| Identifier lookups | NDC directory and NDC lookup | GUDID and UDI |
| Market status and approval | Orange Book, Purple Book, patents and exclusivity, biosimilars, generic drugs | 510(k) database search, PMA (premarket approval), predicate devices, substantial equivalence |
| Other coverage | Drug shortages, product-specific guidance, postmarketing requirements, published evidence on drug interactions | EU MDR and IVDR |
| Recalls | Drug recalls | Device recalls |

On the drug side, the plugin's listing puts much of its weight on labeling and on questions of patents, exclusivity, generics and biosimilars. On the device side, it centers on 510(k) and PMA records, along with the related topics of predicate devices and substantial equivalence.

Safety forms its own category, which the listing calls drug safety and pharmacovigilance. It includes adverse events and three named systems, FAERS, VAERS and MAUDE, and it lists vaccine adverse events explicitly. Recalls appear here for both product types, and post-market surveillance completes the category. A researcher comparing a drug with a device can therefore use one plugin for both, while consulting a different set of records for each.